Finding potential rebalancing candidates in a portfolio is the job of a valuation assessment, one of several analyses that a user can request from Claude. For a read on execution quality, the user asks for earnings surprise analysis. To see alpha generation, the user asks for a benchmark comparison. For overall performance over different time horizons, the request is weighted returns. Claude Academy's portfolio performance review workflow combines all four in its Analyze phase, which follows data retrieval.